**Q: FERPA in the footprint: which notice, and what gets flagged?**

The notice is the annual directory-information / rights notice under 34 C.F.R. § 99.37. The policy-monitor skill in the privacy-legal plugin (Anthropic's claude-for-legal GitHub repository) diffs practice against it when the config's `## Regulatory footprint`, the list of regimes in scope, has a FERPA entry for a school or school service provider. While scanning saved outputs, the sweep flags three things: new categories of disclosure to service providers under the school-official exception, new directory-information elements, and changes that implicate parental-consent flow-through. This comparison happens in addition to the diff against the website privacy policy.